**Q: Our team doesn't run everything through Claude Cowork. I assume that rules out the S&P Global Plugin, since it's a Cowork plugin?**

No, it doesn't rule it out. The S&P Global Plugin in the anthropics/financial-services repository does follow the Claude Cowork standard, but its README says that all of the skills and the underlying data layer are platform-agnostic. The skills are built on open standards, specifically MCP, and are designed to work across AI platforms and agent frameworks. The README invites other uses in plain words: "If you want to use these skills in another environment, please do."